# Help desk triage: early tickets about Claude's Microsoft 365 connector

Three reports look alike to members ("Microsoft 365 doesn't work in Claude") but have unrelated causes. All three concern work or school accounts in a Microsoft Entra tenant.

## "It says an administrator must grant app permissions"

**Cause:** The member tried to connect before the tenant's one-time admin consent was given.

**Action:** Send the ticket to a Microsoft Entra Global Administrator. Retrying won't help, because the connection fails until that administrator approves the necessary permissions.

## "Authorization with the MCP server failed," with a code beginning `ofid_`

**Cause:** For the Microsoft 365 connector, this is one of the ways a Conditional Access block appears at connection time. Conditional Access refers to the tenant's Entra sign-in policies.

**Action:** Record the full reference code, since Anthropic's Support team can look it up. Confirm which connector produced it, because an `ofid_` code from some other connector isn't by itself a sign of Conditional Access. An Entra admin can then check the member's failed entry on the **User sign-ins (non-interactive)** tab of the sign-in logs, where the **Conditional Access** tab names the policy.

## "I'm connected, but Claude can't read my notebook"

**Cause:** If the item is a OneNote notebook, the format isn't supported. The connector reads these from SharePoint and OneDrive:

- Word, Excel, and PowerPoint files, with older .doc, .xls, and .ppt versions included
- PDF
- plain text such as .txt, .md, and .csv

**Action:** Tell the member that formats outside the supported set, OneNote among them, can't be read.